Ingrid's OAuth app has just turned **Active**, but people who add her legal-research connector in Claude still go straight to her ordinary login page. She assumed that publishing the app was the last step.

One remains: for signing in with Claude (beta, for remote connectors with a Verified listing), Anthropic also reviews the sign-in option itself. Ingrid submits it this way:

1. Show the login page's Claude button to everyone, where it had been limited to test users.
2. Switch to the organization's default workspace in the Claude Console.
3. Open the app from **OAuth apps**.
4. On the **Settings** tab, under **Connectors**, click **Submit for review**.
5. Select the connectors whose servers use this app.

She can check the connector's status in the same place afterward.